A Mac with macOS 13 (Ventura) or anything newer qualifies, and so does a PC with Windows 10 or a later Windows release. Linux users need one of two distributions, either Ubuntu from 22.04 LTS onward or Debian from 12 (bookworm) onward, and the machine's architecture has to be x64 or arm64. These versions make up the system requirements for Claude Desktop, the app that runs Claude on a computer, whose Linux build is in beta.